**Deleting a Claude chat does not remove a sent file from the app**

Once a file has reached a connected app, it stays there even if the Claude chat or session that sent it is deleted. The app's terms and privacy policy govern that copy, or your organization's agreement with the app does. Keep in mind that a photo or video can carry metadata, including where it was taken. These points apply to anything sent with Claude's beta feature named file transfers with connectors.